A podcast producer wants a script to pull the recording of last week's panel session. She holds two identifiers for it, a plain number and a longer string with a slash in it, and she does not know which to send.

The REST API runbook in the partner-built Zoom plugin (Anthropic's knowledge-work-plugins repository) separates the two. The numeric Meeting ID is used for many standard meeting operations. The Meeting UUID is used for some past-instance, recording and report operations.

Since she wants a recording, she should check whether the docs for her endpoint mention a UUID. If they do, and the value contains `/` or `+` as hers does, the runbook says to encode it carefully. That means applying the required URL encoding, with double-encoding of the UUID where needed.